A platform team at a travel-booking company keeps a wiki table of the setups that its Claude agents run in. The table is always out of date, so an engineer wants an internal admin page in Go that reads the real state.

In Claude Managed Agents such a setup is an environment, an object with an `env_...` ID that holds configuration such as networking and that sessions reference. The Anthropic Go SDK has one call for the list and one for a single environment, both under `client.Beta.Environments`:

```go
environments, err := client.Beta.Environments.List(ctx, anthropic.BetaEnvironmentListParams{})
if err != nil {
    panic(err)
}

env, err := client.Beta.Environments.Get(ctx, environment.ID, anthropic.BetaEnvironmentGetParams{})
if err != nil {
    panic(err)
}
```

`List` suits the overview screen and needs only an empty params struct. `Get` suits the detail screen and takes the environment ID as its positional argument.